Claude in Chrome, the extension that lets Claude act on websites for you, can keep a successful prompt as a skill, which is a saved workflow you can run again. Ask Claude to save it and give it a name, for example: "Can you save this as a skill? Call it 'prep-tomorrow' and have it review my calendar, flag external meetings, and check for missing rooms or links." To trigger it, type "/" and select it. The classic side panel uses shortcuts instead.